Presentation checks form one group in the pre-delivery QA checklist of `/validate-data`, a skill in the data plugin of Anthropic's knowledge-work-plugins repository. They require that bar charts start at zero, axes are labeled and scales stay consistent across panels. Numbers need appropriate precision, consistent currency and percentage formatting, and thousands separators where needed. Titles should "state the insight, not just the metric" and specify date ranges. Known limitations and assumptions must be stated explicitly, and someone else should be able to recreate the analysis from the documentation provided.